The effort level in Claude's model menu, and the thinking toggle on models that have one, give Claude more time to think through a task. When Claude is producing a file such as an interactive PDF form, the user can raise the effort level or turn thinking on to get a higher-quality output. Both adjustments are optional, and the thinking toggle is available only if the selected model offers it.